Availability of the web fetch tool, with and without dynamic filtering (code-based trimming of fetched content), spans the Claude API, Claude Platform on AWS, Claude Models on Google Cloud (Anthropic managed) and Microsoft Foundry. Foundry has a caveat: deployments hosted on Azure support only `web_fetch_20250910`, so they get no dynamic filtering, response inclusion or cache bypass. For Claude Mythos Preview, web fetch is available on the Claude API and Microsoft Foundry.